**Traditional and AI-native planning and design compared**

Anthropic's AI-native SDLC playbook (Louis Claxton, August 21, 2026) contrasts two ways of running the first two stages of the software development lifecycle. The descriptions of traditional practice are the playbook's own. In the AI-native column, `intent.md` is a proto-spec in the originator's terms and `spec.md` is the requirements and design spec derived from it.

| | Traditional | AI-native |
|---|---|---|
| Planning route | The idea moves through backlog entries, user stories, story points and refinement meetings. | The originator brainstorms with Claude and writes `intent.md`. |
| Fidelity | Ownership transfers at each handoff, leaving engineering several steps from the original meaning. | The idea stays in the originator's own terms. |
| Time to a captured idea | Elicitation and refinement take multiple weeks. | The playbook expects hours. |
| Requirements and design | Analysts formalize requirements, then designers parse them back into a design. | Both happen in one prompted session. |

The playbook grants that analysts and designers are kept separate for accountability, but it calls the arrangement slow and lossy. In the single session, Claude reads the accepted `intent.md` and writes a spec constrained by the organization's skills for brand, security, compliance and UX, with areas of concern flagged. That session requires an `intent.md`, those four kinds of policy written as skills, and a product owner with Claude access. No engineering skill is required, and the product owner reviews the spec without writing it.

For the planning play, the leading indicator is the time from first conversation to a committed `intent.md`, read from git history. One lagging indicator is the survival rate, meaning the share of intent files the product owner accepts into Design rather than closes. The other counts changes made to an `intent.md` after the first `spec.md` commit for the same change.